**Q: Base44 plugin for Claude: just a CLI skill and an SDK skill, correct?**

No, it has five skills. The one-line description in the Claude plugin marketplace mentions only CLI project management and SDK development, but the Base44 listing includes all of these:

- `base44-cli` covers the base44 command-line tool for projects.
- `base44-remote-dev` connects your own coding agent to the Base44 sandbox for remote development.
- `base44-sandbox` is for developing an app inside Base44's cloud sandbox, with no local checkout and no deploy or push commands.
- `base44-sdk` covers the library for communicating with base44 services.
- `base44-troubleshooter` investigates production issues using backend function logs and workflow run history.